**Troubleshooting: "We Have MFA, So Why Do We Fall Short of the CVP Requirement?"**

**Symptom.** An internal check finds that accounts with multi-factor authentication (MFA) still miss the phishing-resistant standard of Anthropic's Cyber Verification Program (CVP).

**Cause 1: the factor does not qualify.** The program accepts a FIDO2/WebAuthn security key, a passkey held on the device or in a password manager, or a smartcard/PIV, consistent with NIST SP 800-63B-4 and the CISA fact sheet "Implementing Phishing-Resistant MFA". Push approvals, authenticator-app codes, emailed codes, voice, and SMS are all excluded.

**Cause 2: the wrong deadline was assumed.** Timing depends on the grant.

- *Defense Access, organization:* accounts that can sign in to the Granted Workspace (the workspace the grant covers) or hold credentials for it need MFA from the time of access, and phishing-resistant MFA by the Cutoff Date, December 15, 2026.
- *Defense Access, individual:* MFA is required from the date access is granted and phishing-resistant MFA by December 15, 2026. Sign-in to the Anthropic account holding the grant goes only through Google or an equivalent identity provider.
- *Red Team Access:* phishing-resistant MFA is required from the time of access.

**Cause 3: coverage is too narrow for Red Team Access.** Protecting workspace accounts is not enough. The same MFA must guard Approved Users' accounts at the customer's identity provider, cloud identities on AWS, Google Cloud, or Azure that can call the model, administrative access to anything that issues or stores model credentials, and any virtual desktop or enclave used to meet the requirements.

**Cause 4: magic links are still in use.** Email magic-link sign-in must be disabled for Red Team Access, and for organizational Defense Access by the Cutoff Date. An individual must not use it by that same date.